**Two instruction files disagree**

Amara's personal defaults say to indent with tabs. The open-source project she contributes to says spaces. Her Claude Agent SDK agent loads both sets of instructions, and she assumed the project's would simply win.

The SDK makes no such guarantee. `CLAUDE.md` instruction files exist at several levels, such as user (`~/.claude/CLAUDE.md`) and project (`<cwd>/CLAUDE.md`), and all levels are additive. When both files exist and `settingSources` loads both, the agent sees both. No hard precedence rule ranks one level over another, so the result of a conflict depends on how Claude interprets the instructions.

Amara has two fixes. She can rewrite the rules so they don't conflict, for instance by dropping the indentation line from her user file. Or she can state precedence explicitly in the more specific file, the project one:

```
These project instructions override any conflicting user-level defaults
```